When possible, an iOS app built on the Zoom Video SDK should start its media after the successful join callback, according to notes in the Zoom plugin for Claude. The Swift code that those notes accompany takes a simpler route and starts media right after calling `videoSDK.joinSession`, audio before video:

```swift
try videoSDK.audioHelper.startAudio()
try videoSDK.videoHelper.startVideo()
```

Both the code and the recommendation come from the plugin's example named iOS Session Join Pattern, part of its `video-sdk` skill.